Two is the largest number of non-archived CA (certificate authority) certificates that one tunnel can carry. A tunnel that already has one such certificate has room for one more, and a tunnel with two is at its maximum. This cap applies to tunnels in the Tunnels API of the Claude API, a research preview, where the Create Tunnel Certificate endpoint registers each certificate.